**Project knowledge versus project instructions in classic Claude projects**

*I keep pasting the same background documents and the same "please be formal" note into each new chat. Can a project hold that for me? I see spots for knowledge and for instructions and don't know which is which.*

A classic Claude project holds both. The knowledge base is for material: upload documents, text, code, or other files, and Claude uses them as context and background for the individual chats within that project. Your background documents belong there.

Project instructions shape how Claude responds, and you define them per project. Your request for a more formal tone fits there, as would telling Claude to answer from the perspective of a particular role or industry.